**Q: I've never written a serious prompt. What do the first few chapters of Anthropic's Bedrock prompt engineering course cover?**

The opening level of the Bedrock Edition of Anthropic's Prompt Engineering Interactive Tutorial is labeled Beginner, and it has three chapters:

- Chapter 1: Basic Prompt Structure
- Chapter 2: Being Clear and Direct
- Chapter 3: Assigning Roles

Each of them consists of a lesson and a set of exercises. The course, which lives in the anthropics/courses GitHub repository, is meant to be taken in chapter order, so you would start at `01_Basic Prompt Structure` and finish Assigning Roles before moving to the Intermediate level, which begins at Chapter 4.